Two minutes after adding a record at her DNS provider, Mei, IT coordinator for a chain of dental clinics, sees the word "Pending" next to the company domain in Claude's admin settings and assumes something broke.

Probably nothing has. She is doing domain verification for single sign-on (SSO), which Claude offers on Team plans, Enterprise plans and Console organizations. After publishing the TXT record, an administrator should wait 10 minutes for the DNS change to propagate, and DNS changes can take 24-48 hours to propagate globally.

A green "Verified" badge signals success, at which point the instructions page can be closed. While the domain shows "Pending," the "Refresh" button re-checks DNS. Refreshing won't produce Verified until the published TXT record exactly matches the expected value, so repeated clicks can't fix a wrong record.